**Planning memo: one training dashboard for two Claude Enterprise organizations**

After the merger, the company runs two Claude Enterprise organizations, and leadership wants the learning management system to show course activity for both. This memo records what the Admin API offers for that and what each organization has to arrange.

*The data.* Claude Academy (academy.claude.com) is where Anthropic publishes courses on using Claude. One member's record in one course is called an enrollment. The Admin API returns each as an object whose `type` is `academy_enrollment`, with an `id` that looks like `acen_01HXYZABCDEFGH`. Reading these objects lets a learning management system, or any other internal tool, display who took a course and who completed it.

*Eligibility.* Only Claude Enterprise organizations can call the enrollments endpoint, and an organization with HIPAA readiness enabled can't. Confirm both points separately for each of the two organizations before building anything.

*Keys.* The endpoint needs an Enterprise Admin API key that carries the `read:academy` scope. An organization's primary owner creates it in claude.ai. Two limits shape the plan:

1. A key sees enrollments only in the organization where it was created, so the dashboard needs two keys, one requested from each primary owner.
2. The scope can't be attached to a key that already exists. The Admin API keys that both teams hold today lack `read:academy`, so both keys will be new.

*Storage.* Whoever holds one of these keys can read that organization's member email addresses and course records. Both go into the secrets manager.

*Tooling.* If the integration uses an Anthropic SDK or the `ant` CLI, install the latest version.